**We've spent two meetings debating whether our old Claude eval is any good. Nobody has touched it in a while. How do we move forward?**

Find out whether it runs. Before any deeper audit, execute the eval once end-to-end on a handful of cases, or locate a recent results file. A surprising number of discussions about eval quality turn out to be about code that doesn't currently run, and your two meetings may belong to that group. A few cases are enough for this step, so there's no need for a full pass. Once you have a working run or recent results in hand, move on to checking the cases, harness, metrics and grader.